Porting tool-conversion code between Anthropic SDKs means checking what each client-side MCP helper accepts. Five languages pass all the Model Context Protocol (MCP) tools at once with a client or session: Ruby `Anthropic::Mcp.tools(tools, mcp_client)`, PHP `BetaMcp::tools($tools, $mcp)`, Java `BetaMcp.mcpTools(tools, mcpClient)`, Go `mcp.NewBetaTools(tools, session)` and TypeScript `mcpTools(tools, mcpClient)`. C# passes no tools, only the client, in `BetaMcp.ListToolsAsync(mcpClient)`. Python converts a single tool per call, so building the tool runner's list takes a loop over `async_mcp_tool`:

```python
tools = [async_mcp_tool(tool, mcp_client) for tool in tools_result.tools]
```